**Message Batches API and the prefix check**

The Message Batches API doesn't follow the per-model defaults for a failed prefix check, the test that `system`, `tools`, and earlier messages are unchanged before a resent thinking block. A batch item that leaves `prefix_mismatch_behavior` unset gets no error, and the API can drop the thinking blocks that failed. So a batch item sent to Claude Opus 5.6, a model whose default elsewhere is a 400 error, isn't rejected for the failure when the setting is unset.